`delivery_health.traces` is the part of a Claude API telemetry destination response that reports the most recent span deliveries to the OpenTelemetry endpoint. It contains `last_error`, a message about the latest failure; `last_error_at`, the time of that failure; and `last_success_at`, the time of the latest successful delivery. Each is `null` until the matching event has happened. A later success does not clear `last_error` or `last_error_at`.

```json
"delivery_health": {
  "traces": {
    "last_error": "last_error",
    "last_error_at": "2019-12-27T18:11:19.117Z",
    "last_success_at": "2019-12-27T18:11:19.117Z"
  }
}
```